**A conversation that seems to cost more each day**

Anneliese built an assistant that helps an editor revise a novel, picking up the same conversation each morning. Her spreadsheet adds every day's reported cost, and the total climbs faster than the work explains.

She is double-counting. For Claude Agent SDK `query()` calls that resume the same session, Claude Code saves the session's totals to its transcript when the process exits normally, then restores them when a later call resumes or forks that session. Tuesday's result therefore already contains Monday's spend, and summing the two counts Monday twice.

Anneliese should read `total_cost_usd` from the latest result and treat that as the session total, in TypeScript and Python alike. This applies from Claude Code v2.1.277; before that version, a session resumed through the SDK or `claude -p` started its totals at zero. The session total is a client-side estimate, not authoritative billing data.